`/product-tracking-instrument-new-feature` is one of the seven slash-command skills in the Product Tracking Skills plugin, listed in the Claude plugin marketplace. Its job is to update the product's tracking plan when features ship or change. Unlike the six skills that carry out the initial instrumentation in sequence, it is meant for use as the product evolves.